What could make a hotel front-desk agent's tool list differ between its first and second request? Its developer finds two things: the list is assembled from whichever MCP servers are connected at that moment, and one description ends with today's date. On Claude Sonnet 5.5, a model with preserved thinking, `tools` should not differ from request 1 to request 2, because the Claude API matches the set against each earlier `thinking` block's `signature`.

The drift sources to check are a list built from live state (connected MCP servers, plugins, permissions, a feature flag) and descriptions or schemas rendered with anything dynamic. Diffing consecutive requests with `prefix_diff.py` shows the second kind like this:

```text
tools: lookup_order description changed at char 23: "...order by id." -> "...order by id. Today is 2026-09-02."
```

Array order is ignored, since tools are compared as a name-keyed set.